To check that a newly generated HTML results file rendered properly, an agent session opens it. The file covers a hillclimb (rounds of changes scored on an eval) for a board-game rules helper on the Claude API, and the generating script copied every case's transcript into collapsed panels, including those of the held-out test split. The same session proposes the next change.

That check exposes the held-out set. In Claude Platform's hillclimb workflow an extra results page, one beyond `report.html`, is built by a script, but the script is no shield: whatever it embeds, the session reads on opening the page to check it. The fix belongs in the script. It leaves test-split transcripts, artifacts and judge explanations out of the embed altogether and writes a link to each file in their place.